**If an MCP icon declares `mimeType: "image/png"`, can I take that at face value and hand it to my PNG renderer?**

No, that declaration is only advisory. In the Model Context Protocol specification (2026-07-28), consumers of icons must validate both the MIME type and the file contents before rendering. Detect the real content type from the file's magic bytes, the signature bytes that identify its format. If the detected type doesn't match the declared one, or is unknown, reject the icon. An icon labelled `image/png` whose bytes turn out to be another format is a mismatch and gets dropped. Your client also has to maintain a strict allowlist of image types.